**Code review: credential replacement routine for Claude Managed Agents vaults**

*Context: the change adds a routine that swaps out a credential in a vault, the per-user credential store in Claude Managed Agents (beta). The team keeps a history of which services each user had connected. The author's plan reads:*

```
1. Delete the old credential to free its secret_name
2. Create the new credential with the same secret_name
```

**Comment on step 1.** Deleting here loses the history. In Managed Agents, deleting a credential, or a whole vault, is a hard delete and leaves no record. Since we want an audit trail, this step should archive:

```
POST /v1/vaults/{id}/credentials/{cred_id}/archive
```

**Author's reply.** I chose delete for two reasons: the old secret has to go, and the new credential needs the name.

**Reviewer.** Archiving meets both. It purges the credential's secret payload, so the old value is gone. It also frees the credential key, which is `secret_name` for an environment variable credential and `mcp_server_url` for an MCP credential. Step 2 can reuse the key unchanged. The key remains visible on the archived credential, and that is the part our history needs.

**Comment on request setup.** The routine sends raw HTTP requests, so make sure they include the beta header `managed-agents-2026-04-01`. It is required for vaults no matter which model the agent runs, because the beta status holds for all models.

**Revised plan.** Archive the old credential, then create its replacement under the same `secret_name`.